**Keeping prompt and agent hooks within listed Bedrock regions**

Prompt and agent hooks on Amazon Bedrock can be held to a set of regions. Claude Code 2.1.359, released on January 5, 2027, changed them to remain in the regions of an `availableModels` list under two conditions. The list has to be a managed one, and the matching setting has to be `"exact"`. The name of that matching setting is `availableModelsMatch`.